Startup code in a hotel chain's review reply tool reads environment variables one at a time and stitches cloud credentials together by hand. It does this twice, since some properties reach Claude through Amazon Bedrock and others through Microsoft Foundry.

The Anthropic C# SDK has a `FromEnv()` credentials helper for each of these clients:

- `AnthropicBedrockClient`, in the `Anthropic.Bedrock` package, accepts `AnthropicBedrockCredentialsHelper.FromEnv()`. This client serves the `bedrock-runtime` endpoint and its `InvokeModel` API.
- `AnthropicFoundryClient`, in the `Anthropic.Foundry` package for Microsoft Foundry, takes `DefaultAnthropicFoundryCredentials.FromEnv()`.

The class names differ in pattern, so each has to be typed exactly: the Bedrock one ends in `CredentialsHelper`, and the Foundry one begins with `Default`. Neither helper is mandatory. Both clients also accept explicit credentials, which suits any deployment where the hotel tool already holds the values itself.